**A colleague told me Claude for Outlook can deal with meetings that repeat, like a weekly team check-in. Is she right?**

She is. Anthropic added support for recurring meetings to Claude for Outlook in the update it announced on December 16, 2026. Claude for Outlook is the add-in that brings Claude into Microsoft Outlook, and Anthropic described its new features under the label "Email and meetings in Outlook."

Recurring meeting support arrived together with an email feature: users can tell Claude when a drafted reply doesn't match their writing style and save that feedback for future drafts. On the same date, Anthropic said that Claude for Outlook was generally available on all paid plans.